**Q: How do I get the PR review crew from claude-quickstarts to run automatically on my repo's pull requests?**

The pr-review-crew quickstart in anthropics/claude-quickstarts ships a workflow, `ci/review.yml`, that runs its crew of Claude review agents on each pull request that's ready for review. Setup has three parts. Copy `ci/review.yml` into `.github/workflows/`. Put the pr-review-crew folder, leaving out `tinyshop/` and `tests/`, into `tools/pr-crew/` on your default branch. Then store your Anthropic API key as the secret `ANTHROPIC_API_KEY`.

```text
.github/workflows/   <- ci/review.yml
tools/pr-crew/       <- the pr-review-crew folder, without tinyshop/ and tests/
```

The README warns that anyone who can push a branch can edit the workflow in their own pull request, so keep the key in an environment with required reviewers, or use a key with a low spend limit.